Lena is porting a long list of routing and authentication headers from an old exporter into Terraform for her insurance company's tracing setup. Some were copied with trailing spaces, and two look like duplicates spelled with different capitals.

The `headers_wo` argument of `anthropic_telemetry_destination`, in the Anthropic Terraform provider, holds the request headers sent with every telemetry delivery, and it has limits she should check first. It accepts at most 20 headers. A name can be at most 128 characters, and two names can't differ only in case. A value must be printable ASCII, at most 4,096 characters, and can't begin or end with a space. Names and values together are capped at 16,384 bytes.

Lena merges the pair that differs only in capitalization, trims the stray spaces from the values, and confirms that the list has no more than 20 entries and fits the total size.